**Q: What does the sample server in the MCP tunnel Docker quickstart actually consist of?**

It is one Python file, `hello_server.py`, written by the `/create-docker-mcp-tunnel` command in the mcp-tunnels plugin. The file creates a FastMCP server named `hello-server` on port 9000, defines a single `hello` tool, and runs with the `streamable-http` transport:

```python
from mcp.server.fastmcp import FastMCP

mcp = FastMCP("hello-server", host="0.0.0.0", port=9000)


@mcp.tool()
def hello(name: str = "world") -> str:
    """Say hello to someone."""
    return f"Hello, {name}!"


if __name__ == "__main__":
    mcp.run(transport="streamable-http")
```

Its Docker Compose service, `hello-mcp`, uses the `python:3.13-slim` image, mounts the file read-only, and installs the `mcp` package before starting the server:

```yaml
  hello-mcp:
    image: python:3.13-slim
    working_dir: /app
    volumes:
      - ./hello_server.py:/app/hello_server.py:ro
    command: sh -c "pip install --quiet mcp && python hello_server.py"
    restart: unless-stopped
```